Control over which websites Claude acts on comes site by site: on Claude's first action there, the user can grant permission once, grant it always for that site, or deny it. In Auto mode that changes, and Claude proceeds on most sites with no request beforehand. These permissions apply to the built-in browser, the web panel inside the Claude desktop app, which Claude uses once it is selected as the preferred browser in Settings and a website task is requested.